Freelance designer Amara builds client websites with Claude Code and has seen screenshots of attractive, themed bars at the bottom of other people's terminals. She wants something similar but has little interest in writing and styling a shell script herself.

What she saw is the Claude Code status line, a customizable bar that runs a shell script, passes it JSON session data and displays what it prints. Pre-built configurations exist for it. Two community projects, ccstatusline (https://github.com/sirmalloc/ccstatusline) and starship-claude (https://github.com/martinemde/starship-claude), provide such configurations with themes and additional features.

Amara has a built-in route too. The `/statusline` command takes a natural language description, generates a script file in `~/.claude/` and updates her settings automatically, for example:

```text
/statusline show model name and context percentage with a progress bar
```